**Update Bundle and Bundles managed in claude.ai**

Update Bundle, the beta Claude Tag endpoint `POST /v1/organizations/claude_tag/bundles/{bundle_id}` in the Claude API, does not accept changes to every Bundle. Some Bundles are managed in claude.ai, and an update aimed at one of them returns HTTP status 400. A Bundle is a named set of access, such as connectors and repositories, that Claude can use in a Slack channel or workspace.